Some figures in a proposal are too consequential to guess. Discounting belongs to the owner alone, and a subcontractor's price is not the owner's to quote. Lead times commit the business to the customer, material costs shift constantly and differ between suppliers, and the labor rate sits at the center of the owner's economics. Square footage estimated from a photo is the classic route to a job going underwater. These six items form the never-invent list that Claude is given by the proposal-builder skill in Anthropic's small-business plugin.